After an agent wraps up one subtask, your application may want its history shortened right then, ahead of the next turn. Claude's beta tool runner supports this as long as its `context_management` parameter has no `compact_20260112` entry, because threshold-based and on-demand compaction don't mix on one runner. With the required beta header in place, call `CompactBeforeNextTurn()` in C# or Go, `compactBeforeNextTurn()` in TypeScript, Java or PHP, `compact_before_next_turn` in Ruby, or `compact_before_next_turn()` in Python.